The opportunity filter in the grant-rfp-writer skill, part of Anthropic's Small Business plugin, ends with two checks that can reject otherwise suitable work. On deadline feasibility, a good fit that is due in four days and carries a portal registration requirement is a no. On incumbent presence, a recompete with a happy incumbent is usually a no.